A shipping company's network team writes most of its tooling as raw HTTP calls, with no client library. A developer there wants a nightly job that fetches the network ranges permitted to reach the company's Claude organization, and needs to know what each request must carry besides a credential.

The Admin API's IP allowlist endpoints are in beta, and every request to them must include two headers: the `anthropic-version` header and this beta header.

```
anthropic-beta: admin-ip-allowlist-2026-10-22
```

That applies to the read, `GET /v1/organizations/ip_allowlist`, and to the write, `POST /v1/organizations/ip_allowlist`. The SDK and the `ant` CLI send the beta header automatically, so a developer who moves to the Python SDK does not set it:

```python
client = anthropic.Anthropic()

allowlist = client.beta.organization.ip_allowlist.retrieve()
```